Wedding-speech drafts are hard to grade with a simple check, so the maker of a speech-writing app on the Claude API has a grader give each draft a warmth score plus a sentence or two of reasoning. The reasons sit in a separate text file that nobody reads next to the numbers.

The hillclimb/v2 report schema has a metric type that keeps them together. A `Metric` declared with `kind: "judge"` is a float score that carries an `explanation` for every rep, meaning each repeated run of a test case has its own reasoning. Its `scale`, the upper bound of the raw score range, defaults to 10.

```json
{ "id": "warmth", "label": "Warmth", "kind": "judge" }
```

If the grader scored out of some other maximum, `scale` would have to be set explicitly on the metric.